**Sharing custom Claude for Android widgets**

Custom widgets in Claude for Android, the home screen widgets that Claude makes in a chat, can't be shared. A person who sees someone else's widget and wants one has to ask Claude for their own. The feature is in beta on the Pro, Max, and Ultra plans, for Android phones and tablets.